Mariam has just cloned a large monorepo at her new job and is about to try Claude Code on it. She has blocked out an hour to wait for the tool to scan every file and build a searchable store of the code before she can ask anything, and she wonders where that store will live.

There is no such store. Claude Code does not index your entire codebase, and it does not use a vector database to hold information about your code. It works from a system prompt and a set of tools for navigating the codebase on command. When Mariam asks how a module works, Claude Code uses a search tool to look through the repository and reads the files it needs at that point. She can skip the waiting hour and ask her first question.